Producing a Word document or a PDF as the result of a Claude Managed Agents job is a cue to add the matching prebuilt skill, `docx` or `pdf`, just as `xlsx` and `pptx` match spreadsheets and presentations. A developer's custom skill can be added too, and both kinds draw on a combined allowance of 500 skills per session. The value that points to a custom skill is its `skill_id`.